**How a request is attributed under Enterprise Frontier Safeguards on Google Cloud**

Two things place an Enterprise Frontier Safeguards (EFS) request on Claude Models on Google Cloud (Google managed), where EFS is in beta (Preview). The Google Cloud project separates EFS traffic from other traffic; on Claude Platform, which most EFS pages are written for, a workspace does that job. Within the project, a user profile identifies which of the platform's end customers the request is for.

Both appear in a Python call. With the SDK's Google Cloud support installed, the project and region go on the client and the profile goes on the message:

```python
from anthropic import AnthropicVertex

client = AnthropicVertex(project_id="my-project", region="us")

message = client.messages.create(
    model="claude-fable-5-2",
    max_tokens=256,
    messages=[{"role": "user", "content": "Hello"}],
    user_profile_id="uprof_011CZkZCu8hGbp5mYRQgUmz9",
)
```

The region has to be one for which the platform saved a bucket. On the wire, the profile ID travels in the `anthropic-user-profile-id` header, which the SDK fills in from `user_profile_id`. A platform that relays its end customers' own HTTP headers has an extra duty: it must overwrite that header, so that the value sent is the profile ID belonging to that end customer.

The last stage of the path is the platform's Cloud Storage bucket, where retained prompts and responses are stored. The first request should be a test of that stage. Within a few minutes, this command should show a new file:

```bash
gcloud storage ls --long --recursive gs://YOUR_BUCKET_US/slab/
```

Real traffic starts only after the file is seen.